A developer of a recipe-sharing site runs an agent against her GitHub repository every night. She assumed that each run's conversation would vanish when the work ended, and she is surprised that last week's transcripts still exist.

That is how Claude Managed Agents (beta) handles data. Sessions are stateful resources, and their transcripts persist until you delete them. If she wants old runs cleared out, deleting them is a step that she has to take.

The retention status matches this design. Claude Managed Agents, including its GitHub access, is not eligible for zero data retention (ZDR). One exception exists: self-hosted Managed Agents under Legacy ZDR. Outside that case, a session that mounts a `github_repository` resource or uses the GitHub MCP server is not ZDR-eligible. The data handling terms apply to the `/v1/agents`, `/v1/sessions` and `/v1/environments` endpoints.